**Server-side classifier review: no verdict means denial**

Under server-side classifier review, the server's verdict decides each auto mode action that Claude Code sends for checking. If no verdict comes back for an action, Claude Code denies it rather than run it unreviewed. On any connection, that happens when the response ends before the review results arrive or when the results come in a form Claude Code can't read; an LLM gateway or proxy can cause either. On a direct connection to the Anthropic API, a failed server check for the action, such as a timeout, has the same result.